Fresh off a first call with a new client, Olu wants to gather everything he needs before sitting down to open the file, so he is not hunting through emails halfway through.

The matter-workspace skill in the privacy-legal plugin of Anthropic's claude-for-legal repository runs a short intake interview when he types `/privacy-legal:matter-workspace new <slug>`, where the slug is the matter's short name. It asks for seven things: the client, the counterparty (there may be several), the matter type, the confidentiality level, the key facts, matter-specific overrides to the practice playbook, and the slugs of related matters.

Key facts run 2–5 sentences on what the matter is about, who the stakeholders are and what is at stake. Overrides are deviations such as "client requires 24-month LoL cap not 12", a different liability cap, or "counterparty is a strategic partner — relationship-preserving tone".